A Cloudflare Workers isolate cannot run the Node-only `agent-toolset/node` module, and `EnvironmentWorker` pulls that module in. Although `EnvironmentWorker` would otherwise put together the tools, the work item's heartbeat and its force-stop for the developer, code in an isolate has to supply those pieces itself. The claude-quickstarts Cloudflare Worker self-hosted sandbox demo does this with the lower-level `SessionToolRunner`, and its README presents the demo as the reference for using that library class.